**SKILL.md and skill folder naming rules**

SKILL.md, the main file of a Claude skill, must carry exactly that name. Anthropic's "The Complete Guide to Building Skills for Claude" says the name is case-sensitive and accepts no variations, so `SKILL.MD` and `skill.md` are rejected. The folder containing it must use kebab-case, meaning lowercase words joined by hyphens, as in `notion-project-setup`. Spaces, underscores and capitals are not allowed in the folder name.